**Limiting and recording an agent that runs with no person starting it**

When a detection script can invoke Claude with nobody in the path, the team needs fixed limits on the agent and a record of what happened. Permissions and managed settings deny it access to production, and version-controlled config enforces the boundaries between the response tiers, the levels that decide whether a breach is logged, diagnosed or acted on. Timestamps are kept for invocations, findings and triage decisions. The AI-native SDLC playbook sets out these controls as governance for the monitoring loop of Stage 6 (Maintain).